In the portfolio-rebalance-review skill of Anthropic's Claude for Financial Advisors plugin, the analytics pass has two conditions: the analytics platform is connected, and the advisor agrees to the portfolio save that the analytics need. Claude is told to ask for that agreement plainly, once per conversation, before the first save. If the advisor doesn't agree, the review carries on without the analytics. Every save that did happen is named in the closing message.